A corporate trainer is planning workshops for technical, analytical and sales staff. He already knows that operations chores and writing lead usage of Anthropic's agent in the chat interface, and he wants to see what ranks just below them.

Anthropic's sample of Claude Cowork sessions from May 2026 supplies the order. Behind business process and operations (33.4%) and content creation and copywriting (16.4%), software development came third at 8.7%. DevOps and infrastructure followed at 7%. Research and intelligence took 6.4%, and data analysis and business intelligence took 5.8%. Document processing and extraction stood at 4.1%, with sales and revenue operations at 4%. Those six categories complete the top eight of the 20 in Anthropic's taxonomy. The categories describe the work being done in a session, not the job title of the person doing it, and the numbers are shares of sampled sessions.